An overnight catalog re-indexing job for a public library finishes with nothing delivered: the session is idle with an error, and the script never received its result.

The job was an MCP Task, a long-running MCP call in Claude Managed Agents (beta, header `managed-agents-2026-04-01`) with async tools. This symptom appears when the session requires reauthentication before the task ends. The remedy depends on the platform.

On Claude Platform on AWS, reauthentication is required 6 hours after the last user event, so the application should send a `user.message` before that point. The message doesn't reauthenticate a subagent's thread, which is why long MCP Tasks belong on the primary thread.

On first-party Claude Managed Agents, the requirement can arise once a session is several days old. There, the library should start each long MCP Task in a new session.